**Questions and answers about the ticket-triage skill**

*When should the skill be used?*
The ticket-triage skill, from the customer-support plugin in anthropics/knowledge-work-plugins, is intended for a newly arrived ticket that needs to be categorized, given a P1–P4 priority, assigned to a team, or checked before routing to see whether it is a duplicate or a known issue.

*In what order does the work happen?*
Claude is told first to parse the issue, then to categorize and prioritize it. The third step checks for duplicates and known issues, and the fourth determines routing. Generating the triage output and offering next steps complete the six-step workflow.

*Where does the duplicate check look?*
The skill names three places, to be checked as available. The support platform is searched for similar tickets that are open or recently resolved. The knowledge base is checked for known issues or existing documentation. The project tracker is checked for a bug report or feature request that already exists.

*What decides the routing?*
After those checks, Claude recommends a team or queue on the basis of the ticket's category and complexity.

*How is a report of an outage or slowness categorized?*
Speed, reliability and availability issues belong to Performance, whose signal words include slow, timeout, latency, down and degraded.

*What separates Security from Data?*
Security takes security concerns, data access and compliance questions, flagged by terms such as data breach, unauthorized, GDPR, SOC 2 and vulnerability. Data takes problems of data quality, migration and import/export, flagged by missing data, incorrect data or duplicates.